Across 3,766 binder designs tested in the lab, one AF3-derived score reached 1.4 times the average precision of ipAE, as reported in the thresholds reference of the binder-gauntlet skill (anthropics/life-sciences), which cites bioRxiv 2025 papers by Dunbrack and by Overath et al. Results differ from target to target, and the score works best alongside physics descriptors. That score is ipSAE_min, a form of ipSAE, which restricts pTM to the interface, is derived from the predicted aligned error (PAE) matrix and improves as it rises.